**Quick check: on the Claude for Manufacturing floor schematic, you can read a machine's state without relying on the box color?**

Yes. The plugin's artifact style guide states that colour is never the only signal on the floor schematic, its SVG drawing of the plant floor. Every machine box prints its state word beside the machine's name and figures. The seven words are `OK`, `WATCH`, `POOR`, `DOWN`, `NO DATA`, `OEE N/A` and `UNCONFIRMED`. The text is set in `--font-mono`, the monospace font token, and is never smaller than `--text-xs`.